For a demo, a product manager at a pet-sitting marketplace built an agent by filling in forms on the AWS website. The engineer taking it to production wrote down its approval behavior from a table of API defaults, without checking the agent.

That note may be wrong. For Claude Managed Agents on Amazon Bedrock (beta), the Amazon Bedrock console sets its own permission policy values, so an agent created there needs to be read back. In Python, agents are under `client.beta.agents`:

```python
from anthropic import AnthropicBedrock

client = AnthropicBedrock()
```

The engineer reads the agent and looks at `default_config.permission_policy` on each toolset (`defaultConfig.permissionPolicy` in Java and PHP, `DefaultConfig.PermissionPolicy` in C# and Go). The same field appears in the response when an agent is created or updated through the API.